**Q: Our runners obviously need Anthropic's API, so `DIRECT_API_OPEN` in the egress check should be `yes`, right?**

Only if you opened direct API access for the runners. Otherwise keep the template's `no`. The value tells `egress-check.sh`, the egress rule test for self-hosted Claude Code runners using the self-hosted Agent Proxy (public beta), which result to expect from the Anthropic API address in `API_IP`.

With `no`, the script checks that `API_IP` on port 443 is blocked. With `yes`, it requests `https://api.anthropic.com/v1/models` at that address and passes only on a 401 answer:

```bash
code=$(curl -s --noproxy '*' -m 10 -o /dev/null -w '%{http_code}' \
  --resolve "api.anthropic.com:443:$API_IP" https://api.anthropic.com/v1/models)
```

Any other status prints a `FAIL` line that shows the code.